**Q: I invited the wrong email address to our Claude API organization, and the invite is still pending. I believe I can just delete it by its ID. Is that right?**

Yes. The Claude API beta reference has a Delete Invite endpoint that deletes a pending invite, addressed by the invite's ID. If you want to look at the invite first, Get Invite retrieves an organization invite by ID on the very same path.

```
GET    /v1/organizations/invites/{invite_id}
DELETE /v1/organizations/invites/{invite_id}
```

Note the word "pending" in the description of the delete call: `DELETE /v1/organizations/invites/{invite_id}` is documented as deleting a pending invite, which matches your case. Put the invite's ID in place of `{invite_id}` for either request.